**Getting a proposal before any work begins**

When you want Claude to explore a codebase and lay out what it would change before doing so, the Claude Code feature to use is plan mode. Claude's research there consists of reading files and running exploratory shell commands, and the result is a written plan. Until you approve the plan or an individual edit, changes through the file tools are usually held back. One warning applies: your files can still be modified by a shell command executed while Claude is planning.